An operations manager at a streaming radio service comes back from lunch to find her phone full of notifications from Sumo Logic. She needs to know which warnings are the serious ones, what state they are in, and which came from the one monitor that watches audio delivery.

The Alerts capability of the Sumo Logic plugin for Claude searches and retrieves alerts by status, severity and monitor name. Those three criteria match her three questions. Two tools provide the capability:

```
alerts___alertsSearch
alerts___alertsReadById
```

`alerts___alertsSearch` finds alerts, and `alerts___alertsReadById` retrieves a single alert by its ID. She can ask Claude in plain language to search by the monitor's name and a severity, then have it read the one alert she wants to examine.